Several apps at a vineyard share one Java module that drafts tasting notes with Claude. Its author wants the module to accept a ready-made client without caring which HTTP library each app chose, and he is unsure which class to put in the method signatures.

In the Anthropic Java SDK, the answer follows the artifact that each class comes from. `AnthropicClient`, `AnthropicClientAsync` and their implementation classes are exposed by `anthropic-java-core`, and all of them can work with any HTTP client. `AnthropicOkHttpClient` and `AnthropicOkHttpClientAsync` are exposed by `anthropic-java-client-okhttp`, which depends on OkHttp.

So the shared module takes an `AnthropicClient` (or `AnthropicClientAsync`), and an app that uses OkHttp builds one like this:

```java
import com.anthropic.client.AnthropicClient;
import com.anthropic.client.okhttp.AnthropicOkHttpClient;

AnthropicClient client = AnthropicOkHttpClient.builder()
    .fromEnv()
    .build();
```

The `anthropic-java` artifact exposes both groups of classes.